A banker preparing an acquisition pitch has three peers he trusts and three more he added so the table would look fuller. He is unsure whether the extras really resemble the target, yet he worries that a short list will seem thin.

The comps-analysis skill in Anthropic's financial-services GitHub repository, which teaches Claude to build comparable company analyses ("comps" for short), gives direct advice: "When in doubt, exclude the company." It adds, "Better to have 3 perfect comps than 6 questionable ones."

The skill puts comparability ahead of the size of the peer set, and one of its key principles says it is "Better to exclude than force a bad comp". The doubts it names include different fiscal year ends, mixing pure-play companies with conglomerates, and materially different business models. Under that advice, the banker drops the three uncertain companies and keeps the three he trusts.